On a small server in a veterinary clinic's back office, a timer script wakes up each evening and calls the API to start an agent that drafts tomorrow's appointment reminders. Whenever the server reboots, the script fails to come back and the drafts never appear.

A scheduled deployment in Claude Managed Agents (beta) replaces that script. It runs an agent on a recurring cron schedule, and each firing creates a session, so every evening's batch of reminders gets a session of its own. Deployment IDs start with `depl_`.

The developer creates one with `POST /v1/deployments`, or with `client.beta.deployments.create` in the Python or TypeScript SDK. Raw HTTP calls send `anthropic-beta: managed-agents-2026-04-01` along with `anthropic-version` and an API key, while the SDKs add the beta header automatically. Each trigger attempt also writes a `deployment_run` record holding the created `session_id` or an `error.type`.